The office aide who runs the copier wants handouts that come out clean: real grids rather than rows of vertical bars, and drawn lines rather than a string of typed digits. A teacher nearby asks where the picture she projects at the start of class belongs.

The `k12-lesson-plan-creation` skill in anthropics/k12-teacher-skills sets print-safety rules for its Word path, where `lesson.json` is rendered into Word documents. Markdown pipe tables are never used; tabular content goes in a `table` or `data_table` block. Number lines use the `number_line` block instead of a digit string:

```json
{"type": "number_line", "min": 0, "max": 10}
```

The projected picture belongs with the teacher. Anything the teacher displays lives in the lesson plan's Materials and phase script, and a student page carries only what is printed on it.